Kwame writes a build script that generates the listing file for his team's Model Context Protocol (MCP) server. The server runs at a web address and is also distributed on npm, and his first attempt tucked the package details inside the block that holds the URL.

The MCP Registry, which is in preview, lays out such a `server.json` with two top-level arrays. The `remotes` array holds remote endpoints and the `packages` array holds packages, and they sit side by side:

```json
"remotes": [
  {
    "type": "streamable-http",
    "url": "https://email.example.com/mcp"
  }
],
"packages": [
  {
    "registryType": "npm",
    "identifier": "@example/email-integration-mcp",
    "version": "1.0.0",
    "transport": {
      "type": "stdio"
    }
  }
]
```

Kwame changes the script to emit both arrays at the same level as `name` and `version`. The listing then supports remote and non-remote installation, and MCP host applications can choose between them.